**I want to use the `superseded` revocation event to know the moment a plugin's scan allowance stops applying. Will that work?**

No, its timing doesn't support that. On the `claude_plugin_security_scan_override_updated` activity in the Claude Compliance API (`GET /v1/compliance/activities`), an allowance is an administrator's approval of a plugin version despite its security scan's verdict. `revocation_reason` has three values:

- `admin`: an administrator revoked the allowance.
- `superseded`: the system revoked it because a newer completed scan replaced the allowed one, or the allowed scan was no longer on record.
- `unspecified`: the allowance was recorded.

The system records a `superseded` revocation only when an administrator next allows or revokes on that version. The event can therefore come long after the allowance stopped applying, or not at all.